Short agent loops gain little from features designed for conversations that exceed the context window. Take a Claude API agent that runs at most six turns and receives small JSON tool results: it never grows large enough to hit the trigger that clears tool uses or the trigger that compacts, and it builds up too little earlier thinking for clearing it to help. The Claude Cookbook measured exactly this on August 9, 2026 with medium-effort Sonnet, and both rows landed on the baseline cost of about $0.050 per task. The two beta features were context editing and compaction.